On her personal account, a contractor's prototype of a furniture-sourcing assistant searches five supplier sites without trouble. Moved into the client's organization with the same request body, it returns an error.

The client has organization-level domain restrictions configured in the Claude Console, and these apply together with the restrictions in each Claude API request. A request can narrow them but cannot widen them. Its `allowed_domains` must be a subset of the organization's allowed list, and any entry outside that list produces a validation error. When the request's allowed list includes a domain that the organization blocks, the API rejects it with a `400` error that names the conflicting entries.

The contractor should compare the `allowed_domains` field on her web search tool with the organization's settings in the Console, then remove the suppliers that are blocked or missing from the allowed list.